**What can I actually do with plugin versions through the Claude platform's admin-side API? Is it just uploading?**

Uploading is one of four operations. The beta organization Plugins API on the Claude platform groups its version endpoints under `/v1/organizations/plugins/{plugin_id}/versions`, where `{plugin_id}` identifies the Plugin:

```
POST /v1/organizations/plugins/{plugin_id}/versions
GET  /v1/organizations/plugins/{plugin_id}/versions
GET  /v1/organizations/plugins/{plugin_id}/versions/{version}
GET  /v1/organizations/plugins/{plugin_id}/versions/{version}/content
```

In that order, they are Create Plugin Version, List Plugin Versions, Get Plugin Version and Download Plugin Version Archive. The first adds a version by uploading its files, the second lists a Plugin's versions, the third retrieves a single version, and the fourth downloads a version's `.zip` archive. All four endpoints belong to the beta API.